**How do I publish a new version of a Plugin my organization already owns through the Claude API?**

Use Create Plugin Version, one of the Claude API's organization endpoints. You send a POST request to the Plugin's versions path and upload the files that make up the new version:

```
POST /v1/organizations/plugins/{plugin_id}/versions
```

Replace `{plugin_id}` with the ID of the Plugin you are updating. The endpoint adds a version to an existing organization-owned Plugin, and the uploaded files are the content of that version. The same path with GET lists the Plugin's versions, so the HTTP method decides whether you are adding a version or reading the list.